**Q: We're planning to repoint Inference hooks at a different URL next week. Anything I should have on hand beforehand?**

Bring the values of all your custom request headers. In Claude Enterprise Inference hooks, those are the static headers sent with each verdict request so that your AI security server can authenticate the caller. Changing the **Endpoint URL** clears every stored header value, a safeguard that keeps your credentials from being sent to a new destination.

After the URL change, enter the values again and click **Save**. You can't read them off the settings page in advance: values are stored encrypted and never displayed after saving, and only the header names remain visible in claude.ai.